**Q: I'm a bit wary of letting something roam through our company's tools on its own. If Brand Voice searches autonomously, can I see how it reached its findings?**

It is designed so that you can. Tribe AI's README for the Brand Voice plugin for Claude Cowork describes the discovery agent, which searches your connected platforms for brand materials, as "autonomous but accountable." The accountable half means that the agent shows its work with provenance, meaning where its findings came from, and with conflicts among what it found. Tribe AI lists this as one of the plugin's key design decisions. The agent is defined in `agents/discover-brand.md`.